Before her analysts add third-party tools to Claude, an operations manager named Wanjiru asks one question of each: has anyone checked who made it? An analyst has just requested Pyvar Arch Compute, a plugin with architecture notes for contributors to the pyvar codebase.

The answer is on the plugin's page in the Claude marketplace, where the developer tier field reads Verified. The marketplace explains the tier this way: "Verified plugins come from developers whose identity Anthropic has verified." The statement concerns the identity of the developer, and Anthropic is the party that did the verifying.

Wanjiru can record that Pyvar Arch Compute holds the Verified developer tier. If she wants more detail on the tier, the listing has a "Learn more" link beside the explanation.